Tasting notes stopped appearing on a brewery's taproom screens the day its Python script moved from Claude Opus 4.8 to Claude Fable 5.2. The script reads `content[0].text`, assuming the first piece of the response is the answer.

Claude Fable 5.2 responses can carry `thinking` blocks ahead of `text` blocks, so the code should select content blocks by `type`:

```python
note = "".join(b.text for b in response.content if b.type == "text")
```

The head brewer would also like to see why the model picked certain flavor words. Setting `thinking.display` to `"summarized"` returns readable summaries that can be shown on a staff page. Any code that parses the `thinking` field must treat it as display text only, so the script should not build logic on its contents.